A developer of a freight-quote agent on Claude Sonnet 5.5 searches the whole codebase for the word `disabled` and finds nothing. Yet the Claude API has just refused a request with a message saying that an effort level "is not supported when thinking is disabled on this model". The request sends `"thinking": {"type": "between_tools"}`.

The message does apply to this request. In errors about turning thinking off, the phrase "thinking is disabled" covers `"between_tools"` as well as `"disabled"`, so Claude Sonnet 5.5 under `"between_tools"` counts as having thinking disabled. Here the cure is effort at `high` or below, or adaptive thinking. For the agent's error handling, the errors in this family all arrive as HTTP 400 responses of type `invalid_request_error`, and the message text tells which setting needs to change.